An application security engineer wants regular model-driven vulnerability checks on her company's GitHub repositories, but her team has no access to the model that would do the scanning. Claude Security, the hosted form of scheduled codebase scanning, fits this case. Anthropic's AI-native SDLC playbook of August 21, 2026 lists it as a public beta for Claude Enterprise organizations.

The organization connects a GitHub repository, and scans run on Claude Mythos 5 in Anthropic's infrastructure. Because the scan is hosted, the organization gets the findings without needing access to the model itself. Each finding is validated before it is reported and carries a confidence rating, which she can use when triaging. Where Claude Security suggests a patch, the patch is reviewed and applied in Claude Code on the web, and the playbook has it go through the PR review gate like any other change.